Claude Mythos 5.1, Claude Opus 5.5 and Claude Sonnet 5.5 were listed by Anthropic on October 6, 2026 among its most capable models, and it said those models come with every one of three access levels for security teams. A team in Defense Access has them, as does one in Red Team Access or Specialized Access. These three levels are the tiers of the Cyber Verification Program.